An analyst at a logistics firm, Mei, runs an agent with several tools: one crunches a large shipment dataset, one searches thousands of documents, and others return quickly. She is deciding which of them are worth letting run in the background.

Anthropic's guidance for async tools, the feature launched on December 9, 2026 that lets an application tell Claude a tool result is coming later, names three good uses: running tests, analyzing large datasets, and searching across many documents. Mei's dataset analysis and her document search both match that list. Anthropic attaches a condition, though: these are good uses as long as Claude has other work to do while the tool calls run. For each slow call, Mei should check whether the task contains something else for Claude to do in that time.